**Q: If I tweak Lora and redistribute it, can I keep calling it Lora?**

Not without explicit written permission from the Copyright Holder. In THIRD_PARTY_NOTICES.md of Anthropic's anthropics/skills repository, Lora is listed under the SIL Open Font License 1.1 with the Reserved Font Name "Lora." A Reserved Font Name is any name specified as such after the copyright statement. Condition 3 of the license bars a Modified Version (a derivative of the font as originally distributed) from using a Reserved Font Name unless the corresponding Copyright Holder grants that written permission. The restriction applies only to the primary font name as presented to users.